**Questions from an engineer inheriting a Docker Compose MCP tunnel in Claude Enterprise**

*The tunnel's page in claude.ai has no Connect tokens section. Is something broken?*
A missing **Connect tokens** section marks a research preview tunnel, as does a **Beta** badge or a **Beta token**. Read "Upgrading from research preview" first, then turn to expiry and renewal work.

*The previous maintainer thinks a credential leaked. Should the upgrade reading come first?*
No. Responding to a leak takes precedence over everything else, including on a research preview tunnel.

*Once we are past that, do I renew the server certificate by hand?*
That depends on the certificate option. With a setup token or your own certificate authority (CA), renewal runs daily. When 30 days or less are left, it uses the install's CA to sign a new certificate. It requires neither a token nor an API call, and that install's proxy needs no restart. With your own server certificate, renewal is your job.

*We added two hosts. Do they renew too?*
They do not. On Docker Compose, renewal happens on the first host alone, driven by the daily schedule from setup. Copy every new certificate to the added hosts.

*How do I see what each host holds?*
Go to the install's deployment directory on each host and run:

```bash
sudo openssl x509 -in data/tls.crt -noout -enddate
```

*We have more than one install of the tunnel stack. Is checking one enough?*
Check each install separately.